Before approving a budget for AI in his support department, a finance director asks his team for one real company's measured gain, along with an explanation of where that gain came from.

The Claude customer case study on Humach, a customer experience solutions provider, supplies both. It reports that Humach's solution, built on Claude in Amazon Bedrock with the AWS partner Innovative Solutions, led to a 15-20% increase in operational efficiency. The case study attributes the increase to optimized Custom Language Model responses. Custom Language Models (CLMs) are the part of Humach's mAI Pilot platform that processes and indexes client-specific content, creating tailored knowledge bases for digital and human agents. The director should record the number as a range, 15-20%, and as the result reported for Humach's own customer service operations.